Allowing or blocking the browser that Claude opens inside the Claude Cowork desktop app is a job for an Owner or Primary Owner of the Team or Enterprise organization. After signing in to Claude with one of those two roles, that person goes to Organization settings and switches the control named Built-in browser on or off. Since the feature rolls out gradually, the control might not be visible yet for every organization.